**How does Augment Code decide whether a model is any good at code? I'm curious whether they looked once and moved on or whether they keep checking.**

They keep checking. Anthropic's case study on Augment Code says the team regularly tests available AI models, and that it does so using contractors who work on real-world code tasks. In those tests, the case study reports, Claude consistently performed well. It gives no scores and names no model version for these tests, though co-founder Scott Dietzen singled out Claude Sonnet when he said, “Sonnet has abilities beyond other code models.” Testing also came before the original decision: Augment selected Claude on Google Cloud after trying multiple AI models.